A `bash` command that has nothing to do with memory can still cause a self-hosted Claude Managed Agents worker (beta) to exchange changes with a memory store. Any tool that executes in the sandbox counts, including `read` and custom tools. When such a call finishes, the worker looks at the time since it last synced. Past the threshold, updated memories come down from the store and the agent's modified files go up. That threshold is the sync interval, 15 seconds by default, and it is evaluated after tool calls only, never on a clock.